# How to set up a deployment of the commerce-agents shopping agent

These steps apply to the shopping agent in Anthropic's repository anthropics/commerce-agents, whose core code is the Python package `shopping_agent` in `shopping-agent/core`. A deployment has two pieces to supply, a backend and a configuration, and it uses the rest of the package unchanged.

**1. Implement `StorefrontBackend`.** You will find it in `backend.py`. It has 11 required methods, and beyond those it has three more: `get_account_context`, `get_disclosure` and `checkout_handoff`.

**2. Map the catalog.** If your products come with options and variants, read `docs/backends.md`, which explains how to map that kind of catalog onto `Product`.

**3. Construct a `ShoppingAgentConfig`.** It comes from `config.py` and carries four groups of settings:

- capabilities and domain rules
- the `enable_*` system switches
- cart caps
- grounding lexicons

**4. Know where tool handling lives.** `ShoppingToolExecutor` in `executor.py` has one handler per tool over the shared frame. It is subclassed, and the subclass is passed on as `executor_class`.

**5. Run the core tests.**

```bash
pytest shopping-agent/core/tests
```

Some responsibilities stay with the deploying business. Nothing in the repository places an order or charges a card, since `checkout` renders the cart for the host to complete. Business rules, authorization and compliance are the deployment's.